**I rephrased my question after a refusal and got refused again. I'd passed some documents when creating the thread helper. Are those still being sent?**

They are. In the Claude SDK helper for message threads (beta), a refusal takes back only the messages given to the refused call. Staged messages survive: anything supplied when you created the helper, and anything added with `thread.append(...)` (`thread.Append(...)` in C# and Go, `$thread->append(...)` in PHP). The next turn includes them in a new create request along with the conversation from before the refusal.

If one of those staged messages is what led to the refusal, rewording your own message won't remove it. Read the helper's fields and conversation from `thread.params`, take that message out, and start a new thread from the result.